Claude Platform's Pricing page (https://platform.claude.com/docs/en/about-claude/pricing) is where the complete price list for Claude models lives. Two items on it go beyond base input and output prices: the discounts for batch requests and the rates for prompt caching. The caching rates need a per-model lookup, because a cache read is priced differently from one model to another. On Claude Sonnet 5.5, for instance, a cache read costs $0.10 per million tokens.